`get_meeting_assets` is a read-only meeting asset hub on the main Zoom MCP server. For one specific meeting it retrieves the summary, recording, whiteboards, Zoom Docs and related artifacts, and its verified scope is `meeting:read:assets`. The required string parameter `meetingId` takes a numeric meeting number or a UUID, and the schema prefers the UUID when one is available. The Zoom plugin's tool reference notes that UUID-style values may require double encoding when they contain `/` or `//`.